**Two settings that appear in every effective settings response**

Whichever organization is queried through the Claude Compliance API's `GET /v1/compliance/organizations/{organization_id}/settings`, two settings are present in the result every time. Most settings drop out of the list when administrators cannot change them, but these two report compliance arrangements with Anthropic and are included without that condition. They are the HIPAA compliance setting and the Access Transparency setting.